# Worked example: finishing setup for a one-organization Claude for Government tenant

Dana is the tenant administrator for a new Claude for Government deployment. In the tenant setup wizard she has confirmed the verified domain, given seats to the tenant's organization, and added a routing rule that places people from the agency's email domain into that organization. She passed over the Single sign-on step because the identity provider was not ready.

**1. Seat tiers and Products.** The tenant has exactly one active organization, so the wizard offers Dana both the **Seat tiers** step and the **Products** step. She completes **Seat tiers** first.

**2. Choosing products.** Dana could leave **Products** alone, since the step is optional. She uses it anyway, because it is where she decides which Claude products the members may sign in to. Those products include Claude Desktop, Claude Code, and Claude for Microsoft 365.

**3. Reading the checklist.** The wizard ends at the Finish step, where a live readiness checklist shows the tenant's current state. **Connect single sign-on** is not one of the required steps. Dana holds off on announcing the deployment all the same, because members remain unable to sign in for as long as single sign-on is unconnected.

**4. Closing the gap.** Dana leaves with **Continue later**. When the identity provider is ready, she connects single sign-on and checks the connection with **Test sign-in** on the Single sign-on step.

**5. Revisiting the tiers.** Some weeks after setup, Dana wants to review the seat tiers she configured. She selects **Switch to org view** in the page footer and opens **People > Tiers**, where she can both see the tiers and change them.